**`anthropic_beta_agent`: the permission policy update after upgrading to 0.2.0**

An `anthropic_beta_agent` plans one update after an upgrade to Anthropic Terraform provider 0.2.0 if a permission policy differs from the default where the configuration writes none, either in a `default_config` or on a tool listed in `configs`. For `agent_toolset_20260401`, that update loosens the policy to `always_allow`, so the plan should be read. To keep a policy, do one of two things before upgrading: write it in the configuration, or list the `default_config` or `configs` that holds it in `ignore_changes`.